**Case study: a build agent, a screenshot and a slow tool**

A build agent ran on `claude-opus-5-6` with message threads, the beta Claude Messages API feature (header `message-threads-2026-08-12`) that keeps the conversation server-side. It also used async tools, where a `tool_result` block can carry `status: "running"` and a later block follows for the same call.

*Turn 12.* A user attached a screenshot, the first image in a text-only conversation, and the continue request returned 404 `thread_not_found`. New messages that the stored conversation can't take can cause this error. The agent replayed everything in a new create request and carried on.

*Turn 20.* The agent sent a `tool_result` with `status: "running"` and got the same error. It included that block in the replay, since a create request accepts every result that a request without `thread` accepts.

*Turn 21.* A later `tool_result` for that call produced another 404, immediately after the replay.

The team's rule said that a 404 straight after a replay means the conversation can't be stored. That can be true, for example with a very large conversation, and then the right response is to send it without `thread`. Here the async block was a sufficient explanation, as such blocks can bring the error back even directly after a replay.

The revised rule inspects content first. It looks for a first image, for running or follow-up async results, and for compaction: a `compaction` block in the previous response, or one with a summary in the new messages. Only if nothing matches does the agent drop `thread`. Teams on the SDK thread helper get that fallback by setting `unsupported_request_behavior` (Python spelling) to `continue_unthreaded`; otherwise the helper replays each turn.